**Shorter pauses at a parking kiosk**

Drivers at a parking garage's help kiosk wait while Claude reasons over questions like "Which level is the exit?" Effort, the main control over how readily Claude thinks, is already chosen, and the pauses remain.

Adaptive thinking on the Claude API, where Claude decides per request whether to think, can also be steered by a system prompt line that applies to every turn. This one asks for less:

```text
Thinking adds latency and should only be used when it will meaningfully improve answer quality, typically for problems that require multistep reasoning. When in doubt, respond directly.
```

Claude Sonnet 5.6 is an exception, which matters if the kiosk also works out multi-day fees. On that model, requesting a direct answer can produce mistakes in multistep calculations. To cut its thinking, begin the conversation with the system prompt text from the Sonnet 5.6 prompting guide.